A beekeeping-supply retailer tuned its hive-advice prompts on `claude-sonnet-4-6` and worries that moving to a saved, reusable assistant forces a model change on day one.

It does not: Claude Managed Agents (beta) supports `claude-sonnet-4-6`, and an agent's `model` field takes the ID as a string. The supported IDs are:

- **Opus:** `claude-opus-5-6`, `claude-opus-5-5`, `claude-opus-5`, `claude-opus-4-8`, `claude-opus-4-7`, `claude-opus-4-6`, `claude-opus-4-5-20251101`
- **Sonnet:** `claude-sonnet-5-6`, `claude-sonnet-5-5`, `claude-sonnet-5`, `claude-sonnet-4-6`
- **Haiku:** `claude-haiku-5-5`, `claude-haiku-4-5-20251001`
- **Fable:** `claude-fable-5-2`, `claude-fable-5-1`, `claude-fable-5`
- **Mythos:** `claude-mythos-5-2`, `claude-mythos-5-1`, `claude-mythos-5`, `claude-mythos-preview`

The retailer can create its agent on the current model and try `claude-sonnet-5-6` through a `model` override for a single session, which leaves the agent unchanged.